**Q: I have one PDF and a few unrelated questions for Claude about it. Can a batch handle that, or is batching only for different files?**

A batch can reuse one document. With Claude's Message Batches API, encode the PDF to base64 a single time, then place that data in a `document` block in every request. Each request gets its own `custom_id` label and its own text prompt. In the Python SDK:

```python
import anthropic
import base64

with open("document.pdf", "rb") as f:
    pdf_data = base64.standard_b64encode(f.read()).decode("utf-8")

questions = {
    "my-first-request": "What are the key findings in this document?",
    "my-second-request": "Extract 5 key insights from this document.",
}

client = anthropic.Anthropic()
message_batch = client.messages.batches.create(
    requests=[
        {
            "custom_id": custom_id,
            "params": {
                "model": "claude-opus-5-6",
                "max_tokens": 1024,
                "messages": [
                    {
                        "role": "user",
                        "content": [
                            {
                                "type": "document",
                                "source": {
                                    "type": "base64",
                                    "media_type": "application/pdf",
                                    "data": pdf_data,
                                },
                            },
                            {"type": "text", "text": question},
                        ],
                    }
                ],
            },
        }
        for custom_id, question in questions.items()
    ]
)
```